**PR Steward's Customize option**

**Customize**, under **PR Steward** in **Settings > Code** on claude.ai, lets you choose what PR Steward works on. PR Steward is the Claude Code agent that handles failing checks, merge conflicts, and review feedback on GitHub pull requests you open. The option also affects timing: with **Customize**, PR Steward follows each repository's own setting for when to start. If **Off** or **Only when tagged** was your earlier choice, PR Steward can then start by itself.